**How to choose scopes for Zoom Phone numbers and plans**

These steps use `granular-scopes.md`, the OAuth scope reference in the Zoom plugin of Anthropic's knowledge-work-plugins repository, which draws on Zoom's developer docs. A granular scope is the permission string listed against a Zoom API endpoint. Every scope below is listed with an `:admin` variant and a `:master` variant.

1. **To read numbers,** decide whether you need one number or a list. Get a phone number uses `phone:read:numbers`, with the resource in the plural. List phone numbers uses `phone:read:list_numbers`.

2. **To change or remove numbers,** switch to the singular resource. Update a phone number uses `phone:update:number`, and Delete unassigned phone numbers uses `phone:delete:number`.

3. **To update a site's unassigned phone numbers,** use `phone:update:site_number`, which is a separate scope from the general update scope.

4. **To add BYOC phone numbers,** use `phone:write:byo_carrier_number`. The abbreviation BYOC appears in the endpoint name, while the scope spells the resource as `byo_carrier_number`.

5. **To connect a number with a user,** use the `user_number` resource. Assign a phone number to a user is listed with `phone:write:user_number`, and Unassign a phone number with `phone:delete:user_number`. Among the Phone Numbers endpoints, only these two are listed with an unsuffixed scope as well as the `:admin` and `:master` forms.

6. **To look up plans,** one scope serves both Phone Plans endpoints. List plan information and List calling plans each use `phone:read:list_calling_plans:admin` or `phone:read:list_calling_plans:master`.